**Drafting a runbook line: "`_sent` means coordinator to worker, `_received` means worker to coordinator." Accurate?**

It is accurate for one stream only. In a Claude Managed Agents (beta) multiagent session, a coordinator agent delegates to other agents, and each runs in its own thread with its own event stream. The events `agent.thread_message_sent` and `agent.thread_message_received` take their direction from the thread whose stream carries them, not from the coordinator.

Your line holds on the session-level stream, which is the primary thread: there, `_sent` is the coordinator issuing a task or follow-up, and `_received` is an agent sending the coordinator a report or question. On a worker's stream, the worker is the reference point. A version that holds everywhere reads: "`_sent` means this stream's thread sent a message, and `_received` means a message arrived on it."